**Q: My browser's on the newest version and my admin says mailbox access is approved, but Claude for Outlook still can't search or touch my draft. Could my ad blocker really have anything to do with it?**

Yes, it could. Some content blockers, ad blockers among them, can stop Claude for Outlook from searching your mailbox, reading attachments, or changing a draft you have open. This happens even in a current browser, and the effect is the same as running Chrome or Microsoft Edge at version 137 or earlier.

To fix it, turn off the content blocker. Then reload the page or restart Outlook, and try your request again.